Beta is the status of client-side fallback on every platform that offers it. The feature, in which SDK middleware retries a refused Claude request on developer-listed models, is available on these seven:

- Claude API
- Amazon Bedrock
- Amazon Bedrock (bedrock-runtime)
- Claude Platform on AWS
- Claude Models on Google Cloud (Anthropic managed)
- Claude Models on Google Cloud (Google managed)
- Microsoft Foundry